**Microsoft Entra ID in the Claude apps gateway AWS example**

Microsoft Entra ID can replace Okta as the identity provider in Anthropic's example `gateway.yaml` for Claude apps gateway on AWS (a working example, not a supported production deployment). Only the `oidc` block is specific to Okta, so the edits stay there. Point `issuer` at the Entra tenant, delete the `userinfo_fallback` key, and drop `groups` from `scopes`:

```yaml
oidc:
  issuer: https://login.microsoftonline.com/<tenant-id>/v2.0
  scopes: [openid, profile, email, offline_access]
```

The `listen`, `session`, `store` and `upstreams` blocks contain nothing tied to Okta.